**Q: A teammate told me that downloading Zoom Phone recordings or transcripts always takes an admin scope. We only want each person's own recordings and voicemails, so is that really so?**

Your teammate is mistaken. According to the Classic OAuth Scopes reference in the Zoom plugin (part of Anthropic's knowledge-work-plugins repository), the non-admin scope `phone:read`, described as "View your phone information", covers three recording APIs: Get user's recordings, Download a phone recording and Download a phone recording transcript. It also covers four voicemail APIs, namely Get user's voicemails, Get voicemail details, Get user voicemail details from a call log and Download a phone voicemail.